**`WorkspaceMember` as the return value of Update Workspace Member**

A `WorkspaceMember` object is what the Claude API's Update Workspace Member endpoint returns. In the example 200 response below, `type` is `"workspace_member"`, `user_id` and `workspace_id` identify the user and the workspace, and `workspace_role` shows `"workspace_admin"`, the role that the example request assigned.

```json
{
  "type": "workspace_member",
  "user_id": "user_01WxYzAbCdEfGhJkMnPqRsTu",
  "workspace_id": "wrkspc_01AbCdEfGhJkLmNpQrStUvWx",
  "workspace_role": "workspace_admin"
}
```